In an admin panel for a pet-grooming chain's booking agent, the sidebar correctly shows every collection of saved notes, but clicking one produces a permissions failure. The panel's AWS IAM role was given only `aws-external-anthropic:ListMemoryStores`.

That action on Claude Platform on AWS authorizes a single route, `GET /v1/memory_stores`, which enumerates the memory stores themselves. Everything read from within one store belongs to `GetMemoryStore`, even the calls that return lists:

```text
GET /v1/memory_stores/{id}
GET /v1/memory_stores/{id}/memories
GET /v1/memory_stores/{id}/memories/{id}
GET /v1/memory_stores/{id}/memory_versions
GET /v1/memory_stores/{id}/memory_versions/{id}
```

Allowing `aws-external-anthropic:GetMemoryStore` next to `ListMemoryStores` fixes the detail view. The grant is not limited to listing: it also lets the panel read each memory and the version history.